**Decision guide: restrictive or permissive mode in legal-builder-hub**

The `legal-builder-hub` plugin in anthropics/claude-for-legal gates installs of community legal skills with an allowlist. The `mode:` field of `allowlist.yaml` decides how unknown sources are treated.

**What each mode does.** `restrictive` is the template default and fails closed: unknown sources are refused until you add them, so each new publisher needs approval. `permissive` flags an unknown source and asks before installing, which is more convenient and less strict.

**Which mode the setup skill suggests.** The `cold-start-interview` skill offers `permissive` to solo practitioners and small firms, reasoning that they lack IT-curated publisher lists and restrictive mode would refuse everything. It keeps `restrictive` for midsize and large firms, in-house teams and government, whose security policies want a firm gate. The skill always confirms the mode, and Claude is told never to write `permissive` without the user's explicit consent.

**If you choose restrictive, prepare two lists.** First, have your watched registries and any allowlist or blocklist of skill sources ready. The skill accepts pasted contents or a file path, or "no" to add the default. Second, gather approved MCP server URLs. The `connectors:` field stays empty unless you supply them, and in restrictive mode an empty list means any skill that declares a connector is refused.

**Check where the choice was saved.** `/legal-builder-hub:skill-installer` reads this file before fetching anything:

```
~/.claude/plugins/config/claude-for-legal/legal-builder-hub/allowlist.yaml
```

It does not read the CLAUDE.md profile for this gate. A mode recorded only in the profile would leave the installer with an empty allowlist, which silently falls back to permissive whatever you chose.